**A Claude Code mod hook can't soften a decision**

If a hook in a Claude Code mod, `tool.check` for instance, tries to make a decision looser or to reword it, the built-in guard can refuse that answer and keep the original decision in force. The hook has two acceptable results: hand back the value from `await next(e)`, or be stricter. Interactive sessions report the refusal in the transcript and the debug log, while a `claude -p` run reports it in the debug log. The message names the decision involved and contains the option name `(allowModsToOverrideDenyRules)`.